**`Host` and `Origin` validation for a localhost MCP server**

Validation of the `Host` and `Origin` request headers on a Model Context Protocol (MCP) server bound to localhost comes with the way the Express app is created. In the MCP TypeScript SDK, the function that builds the app and performs this validation is `createMcpExpressApp` from `@modelcontextprotocol/express`. The OAuth-protected example for protocol version 2026-07-28 is such a local server, since it starts with `app.listen(3000, "127.0.0.1", ...)`.

```typescript
import { createMcpExpressApp } from "@modelcontextprotocol/express";

const app = createMcpExpressApp();
```